**Q: Does Claude Code's PowerShell tool treat exit code 1 as a failure for every command?**

No. The PowerShell tool, which runs PowerShell commands natively for Claude, can count exit code 1 as a normal result from these commands:

* **Searches**: `grep`, `rg`, `egrep`, `fgrep`, `findstr`, and `git grep`. They use exit code 1 to report no matches.
* **Comparison**: `git diff`. Here exit code 1 means the files differ.

This doesn't happen in every case. When a search is part of a longer command, `Error: Exit code 1` can still appear even though the search worked. If `rg` exits with code 1, for instance, `rg foo | Out-Null` shows the error and `rg foo` doesn't.